**Q: Our backend already uses the OpenAI SDK, and we have Swift code on Apple's Foundation Models framework. Can either one talk to Claude?**

Each has a route, and both are Messages API features. OpenAI SDK compatibility is a compatibility layer that lets you call the Claude API with the OpenAI SDK. Keep its purpose in mind: it is meant for testing and comparing models, so it suits an evaluation of Claude from your existing backend code.

For the Swift side, use Apple Foundation Models. It is a Swift package that makes Claude available as a language model in Apple's Foundation Models framework.